A client ID and a secret have just arrived by ticket for a developer at a solar-panel installer. The company's OAuth server now insists that the quoting agents' server identify itself whenever it asks for a model-proxy token. Pasting the secret into YAML is not an option, since credentials never go in the settings file.

On a self-hosted Claude Managed Agents server with the `gateway` provider and the `oauth_exchange` supplier, `inference.credentials.exchange.auth.type` sets how the server authenticates to the token endpoint. For a client secret, use `client_secret_basic` or `client_secret_post`. Both require `inference.credentials.exchange.auth.secret_file`, the path of a file that holds the secret. Using `exchange.auth` also makes `inference.credentials.exchange.client_id`, the server's OAuth client ID, required.

```yaml
inference:
  credentials:
    exchange:
      token_url: "https://auth.solar.example/token"
      grant_type: "urn:ietf:params:oauth:grant-type:jwt-bearer"
      client_id: quoting-agents
      auth:
        type: client_secret_post
        secret_file: /run/secrets/oauth-client-secret
```